**Reference card: the vocabulary of `clear_thinking_20251015`**

Thinking block clearing is one of the context editing strategies on the Claude API. It is in beta and needs the header `context-management-2025-06-27`. The entries below define the terms that its configuration relies on.

**`keep`.** This is the only configuration option the strategy has. It determines how many of the most recent assistant turns hold on to their `thinking` blocks, and it defaults to `{type: "thinking_turns", value: 1}`.

**`thinking_turns`.** This is the unit of the numeric form, `{type: "thinking_turns", value: N}`. N has to be greater than 0, so zero is not a valid choice.

**`"all"`.** This is the second accepted form of `keep`. It is a plain string with no `type` or `value` wrapped around it, written `"keep": "all"`. Every thinking block stays, which maximizes prompt cache hits.

**Turn in progress.** The assistant turn currently under way takes one of the N places. A value of 3 therefore covers this turn and the two before it.

**Turn without thinking.** An assistant turn that holds no thinking blocks still counts toward N, so it occupies a place even though it has nothing to preserve.

**Continuing message.** A user message continues the turn in progress when `tool_result` blocks are the only thing in it.

**Starting message.** Every other user message opens a new turn, including one that puts text beside its `tool_result` blocks. When a request ends on such a message and the value is 1, no earlier assistant turn retains its thinking.